The developer of a recipe and meal-planning app has blocked out Friday afternoon to bring his team's own encryption key to Claude Platform. Before writing any code, he wants to know whether his organization is ready for it.

Adding a customer-managed encryption key (CMEK) with the Admin API depends on three organization-level conditions. CMEK itself must be turned on for the organization. The Compliance API must be on. Anthropic must also have approved the organization for Access Transparency.

The last condition is an approval that comes from Anthropic, so he should confirm that it is in place along with the other two. With all three met, and his access token, cloud key and workspace ready, he can make the Admin API calls that create the external key, validate it, and attach it to a workspace.